To avoid re-prompting his voice and decision frameworks for every new document, one HubSpot product director captured them once in a skill he wrote himself. With it in place, a short brief and a pointer like a meeting transcript or Slack thread are usually what he supplies when drafting strategy memos and decision docs in Claude Cowork. He is Daniel Jacobson, Director of Product Management for Developer Products, and he calls it his memo-writer skill.